A school's IT coordinator, Gareth, asked Claude for a Friday digest by posting in the main part of a Slack channel, outside any thread. On Friday he sees a brief message from Claude and wonders where the actual recap is.

He should open the thread beneath it. For a Claude Tag routine (a job that runs on a schedule) set up at a channel's top level, Claude usually announces each run in a short top-level message and does the work in the thread under that message.

Where a routine was set up affects where its results land. One set up from inside a thread usually reports back in that same thread each time it runs. If Gareth has a question about the digest, he can mention `@Claude` in a reply under the post.